The Intuit QuickBooks Plugin for Claude covers transaction work as well as reporting. For invoices and estimates, it can create, update, send, duplicate and schedule them, and it can set up recurring invoices. It also records six kinds of entries: bills, expenses, payments, deposits, transfers and journal entries.